**Worked example: one revision pass with skill-creator**

This hypothetical case applies the guidance in skill-creator, a skill from Anthropic's claude-plugins-official GitHub repository that helps Claude create and improve other skills. A user is building a charting skill called `my-skill` and has just reviewed the outputs of 3 test cases in `iteration-1`.

*Reading the transcripts.* Claude looks at how each run went, because skill-creator says not to stop at the final outputs. One paragraph of the draft appears to send the model into unproductive work. Following the principle of keeping the prompt lean, Claude removes it to see what happens.

*Spotting repetition.* In all 3 runs, the subagent wrote its own `build_chart.py`. Skill-creator treats this as a strong signal to bundle the script, so Claude writes it once, saves it in `scripts/` and instructs the skill to use it. Later invocations no longer have to rebuild it.

*Checking the wording.* The revision contains an ALWAYS in capitals. All-caps ALWAYS or NEVER, like very rigid structures, is a "yellow flag" in skill-creator's terms. Claude reframes the line where possible and explains the reasoning, so that the model understands why the request is important.

*Running the next round.* With the changes applied, Claude reruns every test case, baseline runs included, into a new `iteration-2/` directory and aggregates the benchmark. It then launches the reviewer with `--previous-workspace` pointing at the earlier iteration:

```bash
nohup python <skill-creator-path>/eval-viewer/generate_review.py \
  <workspace>/iteration-2 \
  --skill-name "my-skill" \
  --benchmark <workspace>/iteration-2/benchmark.json \
  --previous-workspace <workspace>/iteration-1 \
  > /dev/null 2>&1 &
VIEWER_PID=$!
```

Claude waits until the user reports that the review is finished, reads the new feedback, improves the skill again and repeats.